**Q: So this is odd. I put `mcp_servers` in a Claude API beta request and got a 403 saying MCP servers are disabled. I never disabled anything. Who did?**

An admin of your organization did. The error code `organization_mcp_servers_disabled` means an admin has turned off MCP servers in the Console, so the request cannot use `mcp_servers`. The Claude API beta reference gives it HTTP status 403, and its details object is `BetaOrganizationMCPServersDisabledErrorDetails`.

The cause is an organization setting, which separates it from `mcp_server_name_invalid`. That other code has status 400 and means the model does not accept the name of an MCP server that the request names.